`disableConfigDeprecationWarnings` is a configuration setting for Claude Desktop on third-party (3P). When an administrator sets it to `true` in the configuration source that the devices use, the app hides the notice "Claude may stop connecting to some older servers" along with its other deprecation warnings. The hiding has a limit: the warnings stay hidden only until their last 24 hours. Claude for Government has no admin portal setting that hides this notice.